Every night, a job written by Mei, a data engineer at a freight company, takes inventory of several hundred documents her agent has saved. Each response brings back just 20 entries, so the job makes more requests than she would like.

Twenty is the default of the `limit` query parameter on List Memories, the Claude API's beta endpoint for listing the memories (text documents) in a memory store. `limit` is the maximum number of items per page and accepts 1 to 100, so Mei raises it:

```bash
curl "https://api.anthropic.com/v1/memory_stores/$MEMORY_STORE_ID/memories?limit=100" \
    -H 'anthropic-version: 2026-10-21' \
    -H 'anthropic-beta: agent-memory-2026-07-22' \
    -H "Authorization: Bearer $ANTHROPIC_API_KEY"
```

Two conditions affect the count. With `view=full`, which includes each memory's text, a page holds at most 20 items. Also, `memory_prefix` items, the directory markers for grouped memories, count toward the limit just as `memory` items do.